A deputy general counsel at a construction firm wants a few procedural milestones from her internal notes to appear alongside the facts in her case timeline, so she can see them in one sequence. They did not show up when the timeline was built.

That is the default behavior of the /chronology skill in the litigation-legal plugin, published in Anthropic's GitHub repository anthropics/claude-for-legal. In the in-house `--matter` mode, `history.md` is counsel's running log of decisions, updates, procedural milestones and internal strategy notes, while `chronology.md` is the advocacy-facing timeline of facts. The two are intentionally separate, so events from `history.md` stay out of the chronology unless counsel acts. To bring them over, she pastes the history events she wants in the chronology.